**Q: I read that Claude Code Action sets up MCP servers by default, so I assume their tools are ready to use with no configuration from me?**

Only the first half holds. Claude Code Action (`anthropics/claude-code-action`) does automatically configure two MCP servers, which are servers that provide tools to Claude:

1. A GitHub MCP server, for GitHub API operations.
2. A file operations server, for advanced file manipulation.

Having the servers configured does not make their tools usable. Those tools still need to be explicitly allowed, which you do by passing `--allowedTools` through the action's `claude_args` input.